**Q: Where does a Python MCP server see whether the Claude app making a tool call can handle file transfers?**

Each call declares it in its metadata, at `ctx.meta["io.modelcontextprotocol/clientCapabilities"]["extensions"]["io.modelcontextprotocol/files"]`. Read that value only when `ctx.protocol_version >= "2026-07-28"`. With the low-level `Server` in `mcp` 2.3.0, the tool call handler can start like this:

```python
FILES = "io.modelcontextprotocol/files"

meta = (ctx.protocol_version >= "2026-07-28" and ctx.meta) or {}
caps = meta.get("io.modelcontextprotocol/clientCapabilities") or {}
settings = (caps.get("extensions") or {}).get(FILES) or {}
declared = {} if "revision" in settings else settings
```

Two cases leave `declared` empty, meaning neither uploads nor downloads. One is a call that uses an MCP revision older than 2026-07-28. The other is settings that contain a `"revision"` key, which this server doesn't know. The File Uploads and Downloads extension is experimental, so expect breaking changes.